Dreams, a part of Claude Managed Agents, don't run in any workspace where Anthropic Human Review is off. Anthropic Human Review is the review of automated safety findings by a small team at Anthropic. Turning it off stops dreams in the workspace, and it can also stop Claude Managed Agents sessions, both new ones and those that already exist.